**Metadata-based augmentation and backward compatibility (SEP-1686)**

Metadata-based augmentation is the design decision in SEP-1686, a Model Context Protocol (MCP) proposal created 2025-10-20, to carry task information in `_meta`. A server that doesn't support tasks can ignore that `_meta` content without breaking request processing, since the request parameters remain valid and complete. As a result the feature is backward compatible, purely additive and non-disruptive, and no protocol version negotiation is required. SEP-1686 is preserved as a historical record of the experimental tasks feature in the `2025-11-25` specification.